**`output_config.effort` on Claude Opus 5.6**

`output_config.effort` sets the effort level, the main control over how much Claude Opus 5.6 thinks. Its default is `medium`, which is also the level Anthropic recommends starting from. The field is spelled differently in some Claude API SDKs: Java and PHP use `outputConfig.effort`, while C# and Go use `OutputConfig.Effort`.